**`client.messages.batches.retrieve()` and extra parameters**

`client.messages.batches.retrieve()` is an example of an Anthropic TypeScript SDK method with no query or body parameters of its own. Extra, undocumented parameters given to such a method are silently dropped, and the same happens on `DELETE` requests. Elsewhere they usually travel in the query of a `GET` request or the body of a `POST` request. The workaround for the dropping cases is the `query` or `body` request option in the last argument:

```typescript
client.messages.batches.retrieve(id, {}, { query: { baz: "value" } });
```

Both options replace instead of merging, so `query` must repeat any query parameters the method sends.